Claude Fable 5, a legacy Claude model with the Claude API ID `claude-fable-5`, accepts text and images as input and returns text. Its context window is 1M tokens. Max output is 128K tokens, a figure that describes the limit on the synchronous Messages API. Two cutoff dates are published for Claude Fable 5, and they match: the training data cutoff is January 2026, and so is the reliable knowledge cutoff, the date through which the model's knowledge is most extensive and reliable.